**Questions and Answers: Frameworks or Fixed Paths?**

The answers here draw on Anthropic's "Building Effective AI Agents" guide and its chapter on common architecture patterns.

*What forms can a collaborative multi-agent system take?*
A collaborative system lets agents communicate directly and negotiate roles without a central supervisor. The guide lists group chat orchestration, event-driven coordination and blackboard architectures as its implementation variations, and it distinguishes them by how agents coordinate and share context.

*Should collaborating agents receive strict instructions?*
The guide points instead to frameworks for collaboration. A framework defines how labor is divided, which problem-solving approaches apply and what the effort budgets are. Builders also have to keep agents from bouncing tasks indefinitely and put robust conflict resolution mechanisms in place.

*What does a sequential workflow offer by contrast?*
A sequential workflow sends work along a predetermined path, and its key advantage is operational predictability. The whole process flow can be mapped, execution costs can be estimated, and problems can be debugged by examining specific stages.

*What is the price of that predictability?*
Flexibility is reduced. Edge cases and novel scenarios that don't fit the predefined structure are harder to handle.

*Which jobs suit sequential orchestration?*
The guide lists progressive refinement such as draft-review-polish, stages that can't be parallelized, data transformation pipelines where each stage adds value the next one depends on, and multi-stage processes with clear linear dependencies. As examples it gives outlining a document, validating the outline against criteria and then writing the full text, and producing marketing copy before translating it into different languages.